A firmware developer at a robotics company builds everything on a Linux server. That server already holds an AWS profile for Amazon Bedrock, and yesterday's Claude Code conversation is saved there too. She wants to work from Claude Desktop on her laptop while the coding happens on the server.

An SSH remote session in Claude Desktop fits. On Amazon Bedrock, the Claude Code engine in that session can sign in with an AWS profile on the SSH host, meaning the server that she connects to. She can also resume a Claude Code session that is saved on the host.

Two conditions apply to signing in with the host's profile. Her laptop needs Claude Desktop 7.37095.0 or later, and the host must run Linux or macOS.